**Reading the configured limit after an approval**

Approving a spend limit increase request on the Claude API writes a per-user limit for the member, and the response includes a description of the configured limit. A client finds the cap in `amount` and `currency`, the reset window in `period`, and the target in `scope`, which for one member is `{"type": "user", "user_id": "user_..."}`. The object also has `id`, `auto_raise`, `is_enabled`, `created_at` and `updated_at`. In the Approve Spend Limit Increase Request response, it is the `spend_limit` field, with `"type": "spend_limit"`.